**Q: How do I filter for models with structured outputs in Terraform?**

Read `items.capabilities.structured_outputs.supported` from the `anthropic_models` data source in the Anthropic Terraform provider. The data source returns its models in `items`, and each model's `capabilities.structured_outputs` object has a read-only Boolean `supported` that indicates whether that model supports structured outputs. The following keeps the IDs where the flag is true:

```hcl
data "anthropic_models" "all" {}

output "structured_output_models" {
  value = [for m in data.anthropic_models.all.items : m.id if m.capabilities.structured_outputs.supported]
}
```

With `model_lifecycle` omitted, as it is here, the list contains `active` and `deprecated` models. A `deprecated` model is closed to new adopters and headed for retirement, so it can appear in the result too.